The clinical-trial-protocol skill in Anthropic's anthropics/healthcare repository tells Claude to inform the user whenever it searches ClinicalTrials.gov for similar trials or reviews trial details. From the trials it finds, Claude extracts the study design (RCT, meaning randomized controlled trial, single-arm or crossover), phase, sample size, primary and secondary endpoints, duration, inclusion/exclusion criteria, comparator, and status/results. The search is Step 3 of the skill's research step and goes through the ClinicalTrials.gov MCP Server.